# Design note: delivering network and launcher configuration to Claude Code background agents

**Goal.** Every background agent in our fleet should use the company proxy, Certificate Authority (CA) file, and mutual TLS (mTLS) client certificate, and should start through our launcher, which applies network controls.

**Constraint.** Background agents are hosted by a supervisor, a single process per user that serves all of that user's terminals. Two properties of it shape the design.

- It takes its environment from whichever shell starts it first. An exported variable gets through only if the exporting shell performed the cold start; otherwise the variable is silently missing.
- It and its workers launch Claude Code from a fixed path. They don't resolve `claude` through `PATH`, so a wrapper positioned earlier on `PATH` never sees a background agent.

**Rejected.** Shell profile exports fail on the first property, and a `PATH` wrapper fails on the second.

**Chosen.**

1. Proxy, CA, and mTLS variables go in the `env` block of managed settings. The `env` block of `~/.claude/settings.json` is the per-user alternative. Settings are the one mechanism that reaches all background sessions on all machines.
2. The launcher is configured with the `processWrapper` setting, which prefixes the supervisor, its workers, and the other covered background processes.
3. We leave `CLAUDE_CODE_PROCESS_WRAPPER` unset, because this equivalent variable overrides the setting when both exist. Should we adopt it later, it must arrive through managed settings or `~/.claude/settings.json`, never a shell export.

**Rollout.** Supervisors that are already up retain their original launch configuration. After the launcher setting is deployed, each user runs `claude daemon stop --any`, and the following `claude agents` or `--bg` starts a supervisor that applies it.